**People keep saying "just batch it" about my Claude workload. What does that mean, and how do I tell whether it applies to me?**

They mean the Message Batches API, which is how Claude Platform implements batch processing. An ordinary Messages request goes out alone and gets an immediate response. With a batch, you submit many Messages requests together and they run asynchronously, so you pick up the results later.

In exchange for waiting, you cut costs by 50 percent and get higher throughput. Ask three questions about your workload: is the volume large, does cost matter, and can the answers wait? When all three answers are yes, batching fits. When someone needs the reply right away, keep sending individual Messages requests.